No extra federation work is needed when a team that already reaches the Claude API through Workload Identity Federation adds Claude Code or the Claude Agent SDK, as long as the settings are in the active named configuration file. Those tools check `$ANTHROPIC_PROFILE`, next `active_config` in the Anthropic configuration directory, and lastly `default`, the order the Claude SDK follows. Such a file, also read by the `ant` CLI and useful for switching environments without touching code, is called a profile.